**`request_counts` in a Message Batch**

`request_counts` is a field of the Message Batch object in the Claude API's Message Batches API. It tallies the requests within the batch by status, under five keys: `processing`, `succeeded`, `errored`, `canceled` and `expired`. Every request starts as `processing` and moves to one of the other four statuses only once processing of the entire batch ends. The values always add up to the total number of requests in the batch. The example response shows the shape with placeholder numbers:

```json
"request_counts": {
  "canceled": 10,
  "errored": 30,
  "expired": 10,
  "processing": 100,
  "succeeded": 50
}
```